**Q: I declared `onNotificationServiceStatus` with `override` in my Zoom Windows SDK app and got C3668. Am I right that I should put it behind the same `#if` the SDK uses?**

A: Yes. The Zoom plugin's build-errors guide, in Anthropic's knowledge-work-plugins repository, fixes error C3668 ("did not override any base class methods") by matching the SDK's conditional compilation. A bare declaration fails when `WIN32` is not defined. Guarding it keeps your class in step with the SDK interface:

```cpp
// ❌ Wrong: Will fail if WIN32 is not defined
void onNotificationServiceStatus(...) override;

// ✅ Correct: Match SDK's conditional compilation
#if defined(WIN32)
void onNotificationServiceStatus(...) override;
#endif
```

With the guard in place, your declaration is compiled only when `WIN32` is defined.